**We normally run admin scripts from a central tooling account, after light edits. Can Anthropic's verification access setup be created there instead of in the account I typed into the portal?**

No on both counts. The setup belongs in the account whose ID you entered in Anthropic's Verification Portal, and it has to be run exactly as the portal shows it. Verification checks for exactly that setup, so leave out the edits and don't apply it to a different account. The rule is the same for an AWS account, a Google Cloud project and an Azure subscription. When the setup finishes in the right account, click **I've granted access** in the portal.